**Code review question: what's the risky part of a script that copies our HR roster into Claude Console membership?**

Look hard at what it does with admins. A script that copies members and roles from another system, such as an HR system or an identity provider, can remove your organization's admins or take away their admin role if its credential is able to manage admins through the Admin API.

Start with the credential. An admin's `ant` CLI sign-in token can manage admins (from a listed address when IP allowlisting is on). An API key can once **Allow API keys to perform sensitive actions** is on, with a linked admin account for personal and service account keys. A federation rule token with `org:admin` cannot. Anthropic turned that setting on in some organizations to keep existing scripts working, so check yours.